Priya manages a mobile app launch, and every Monday her director asks who is doing what and what is stuck. The answers are scattered: a vendor delay sits in an email thread, a design decision lives in Slack, and the testing plan is in last week's meeting notes.

Claude in Claude.ai fits this job because it can query several connected data sources at once. It pulls status updates from emails, Slack channels, meeting notes and project tools, extracts information from their different formats, and consolidates everything into one tracker. The tracker shows who is working on what, what is blocked and where things stand.

Priya first connects her tools to Claude and checks that they are toggled on in the chat bar settings. She then asks for a tracker, naming each place to search and each detail she wants recorded per task.